"Code for loved ones: Building customized software to bypass language barriers with my girlfriend" was a session on the agenda of Code w/ Claude 2026 Tokyo, Anthropic's event of keynotes, demos and conversations with the teams behind Claude. The talk was scheduled on the Builder stage from 10:45 to 11:15 Japan Standard Time (JST), among the morning sessions. Its speaker was Siyuan Yan (Matt), listed with Kyushu University as his affiliation.